**Could my app have a "Log in with Claude" button so requests run on each user's Pro or Max plan? I'd store their session tokens securely.**

Anthropic doesn't permit that design. Third-party developers may not:

- offer Claude.ai login in their own applications
- route requests through Free, Pro, Max, or Ultra plan credentials on behalf of their users
- collect, store, or intermediate Claude.ai credentials or session tokens

Secure storage doesn't change the last rule, because holding the tokens is itself prohibited. Signing in to a Claude account has to complete through Anthropic's own flow. Anthropic reserves the right to enforce these restrictions and may act without prior notice. For a product built on Claude, use API key authentication through Claude Console or a supported cloud provider.